**Q: If my Agent Skills loader is supposed to be forgiving, is there ever a case where it should drop a skill entirely?**

Yes, two cases. Lenient validation means warning about issues and loading the skill anyway when possible, but these problems lead to a skip:

- **The `description` is missing or empty.** A description is essential for disclosure, the step where the client tells the model which skills exist.
- **The YAML frontmatter is completely unparseable.**

In both situations, leave the skill out and log the error. Compare that with `name` problems: a name that doesn't match the parent directory, or one longer than 64 characters, gets a warning and the skill still loads.